Through a long election night, a local newsroom's results desk lets its lead agent start a helper for each precinct update. Finished helpers sit idle, and the count creeps toward the session's ceiling.

A Claude Managed Agents (beta) session can hold at most 25 child threads at a time. Idle threads count until you archive them; the primary thread, advisor consultation threads and workflow run threads don't count. Archiving a session thread that has completed its work frees its place. With the Python SDK:

```python
archived = client.beta.sessions.threads.archive(thread.id, session_id=session.id)
print(archived.status, archived.archived_at)
```

The returned object's `status` and `archived_at` show the outcome. Archiving is optional, so a session that stays well under 25 can skip it. The call succeeds only when the thread is `idle`, which means a running helper has to be interrupted first. An archived thread accepts no further input.